When a company has given guidance, the earnings update includes a table titled "MANAGEMENT GUIDANCE vs. ESTIMATES". Revenue and earnings per share each get a row, with columns for New Guidance, Old Guidance, Change and Street (analyst estimates), and a short "Our Take" line comes after. The surrounding page also weighs achievability, sets out key assumptions and notes what guidance, if any, was offered. The earnings-analysis skill in Anthropic's anthropics/financial-services repository names this one-page template part Guidance & Outlook.